Making life easy without ever compromising security is the mission that one European neobank states for itself, and its team says Anthropic's focus on trust, safety and reasoning aligns with it. The same team regards its AI work as early, remarking, "We're just scratching the surface of what AI can do for banking." Both statements come from bunq, in Anthropic's customer story on how the bank uses Claude.